Keeping the corporate login while using Google sign-in

Amina administers accounts for an engineering firm whose staff authenticate with Microsoft Entra ID. She has chosen in-app Google sign-in for Claude Desktop on 3P with Google Cloud's Agent Platform (formerly Vertex AI), and she wants engineers to use their corporate login without being handed a separate Google password.

She federates the sign-in by making Cloud Identity a broker to her identity provider (IdP):

1. In the Google Admin console, she sets up SSO with a third-party IdP and assigns the SSO profile to the organizational unit that contains her Claude Desktop users.
2. She provisions those users into Cloud Identity, either through SCIM from the IdP or with Google Cloud Directory Sync.

The provisioning step is needed so that IAM grants resolve for those users. The app still opens Google's authorization endpoint, while the engineers authenticate with Entra ID.